After a browser call fails, the remaining calls of that turn are answered rather than run, and the wording of the answer isn't yours to choose. In a manual loop over the browser toolset, in beta in the Claude Python and TypeScript SDKs, each skipped call's `tool_result` needs three things: `is_error` set to true, the `toolset_name` copied from the call, and a fixed message. This matches what the SDK's tool runner sends. The message must read, character for character:

```typescript
const NOT_EXECUTED = "Not executed: an earlier action in this turn failed.";
```